**Q: If an NCR has no parts at some location, say nothing in transit, can I just leave that location out of the containment list?**

No. In version 4 of the nonconformance report (NCR) contract in the claude-for-manufacturing plugin, `containment` is a list with one entry per location, ordered by urgency, and all five location types have to be addressed. A location that holds nothing still gets an entry, with a quantity of zero. The contract's reason is that an omitted location reads as "no parts there" rather than "not checked," so whoever reads the record can't tell an empty location from an ignored one. The `ncr-writeup` skill emits this record and the `root-cause-capa` skill consumes it.